A ticket-resale marketplace serves a customer-facing support assistant through the Claude API, and its thirty engineers also use Claude Code heavily. The engineering manager wants to bound how much of the organization's capacity coding sessions can take, and she has been tracking each person's monthly spend in a spreadsheet.

The Claude Code workspace offers both controls. Anthropic creates this workspace automatically when a member first signs in to Claude Code with a Claude Console account, and it keeps that traffic apart from other API workloads. Claude Code usage is rate-limited separately, and admins can cap its share of the organization's limits under Rate limits in the Claude Console, at `platform.claude.com/spending/rate-limits`.

Per-user monthly spend limits can replace the spreadsheet as a control. The Claude Code workspace is the only workspace that supports them, so the support assistant's workspace has no per-user monthly spend limit option.